**Read scopes for contacts, companies, and deals**

Letting Claude Tag read contacts, companies, and deals in HubSpot typically takes three read scopes: `crm.objects.contacts.read`, `crm.objects.companies.read`, and `crm.objects.deals.read`. These three are the usual choice, and the admin picks whichever read scopes are actually needed. The selection happens inside HubSpot while creating a private app, which is the credential step for the HubSpot connector in Claude Tag.